A livestreamer wants to show her audience the tunnels her agent is digging, but once the character is underground the picture is a flat blue screen. This is a known issue in Agent Battle, Anthropic's Minecraft workshop on Claude Managed Agents. The cause is prismarine-viewer issue #250: the viewer does not render y<0, and the bot starts at y=-40.

`npm install` runs a postinstall patch for it. If she has an old `node_modules`, she applies the patch and restarts:

```bash
(cd bot && node patch-viewer.cjs) && ./setup.sh --restart
```

Then she hard-refreshes the page (Cmd-Shift-R). The HUD overlay works regardless, so it keeps working even while the camera view is blank.